**Why doesn't the Claude Office add-in just redirect to localhost after sign-in? My CLI tools all do that.**

A loopback redirect needs a local web server to receive it, and Claude for M365 doesn't have one. The Office add-ins run in a sandboxed browser frame that Microsoft 365 hosts. On top of that, the browser tab where you sign in is isolated from the add-in frame's storage, so the tab can't hand anything to the add-in on its own.

That leaves a registered HTTPS URL as the only valid redirect target. The callback page at `pivot.claude.ai` fills that role: it displays the one-time code from the sign-in, and you paste the code back into the add-in inside Office, which connects the two isolated contexts.